**Why copied MCP examples often need translating**

"Most published examples and training data show v1 code," cautions Anthropic's mcp-builder skill in its guide to v2 of the MCP (Model Context Protocol) TypeScript SDK, and such code has to be translated before it goes into a v2 server. Import lines are one place where the versions differ. For the stdio transport, v2 code imports from `@modelcontextprotocol/server/stdio`, where v1 used `@modelcontextprotocol/sdk/server/stdio.js`. The path that replaces v1's `@modelcontextprotocol/sdk/server/mcp.js` is the package root, `@modelcontextprotocol/server`.